**Briefing: Fast mode comes to Claude Fable 5.2**

On November 9, 2026, Anthropic announced in its changelog that Fast mode was available for Claude Fable 5.2. Fast mode is an option for people who want the performance of Claude Fable 5.2 but want its output to arrive sooner.

**What changes.** The speed of output rises. With Fast mode on, Claude Fable 5.2 produces output up to 2.5 times as fast. That figure is a ceiling ("as much as 2.5 times") and is not promised for every response.

**What stays the same.** Anthropic describes Fast mode as "the same model with a faster setup" and says that, for this reason, quality doesn't change. By Anthropic's account, a user who turns it on is still working with Claude Fable 5.2.

**What it costs.** Pricing is stated per million tokens, the units in which a model's input and output are counted. Fast mode for Claude Fable 5.2 costs $16 per million input tokens and $80 per million output tokens.

**What subscribers need to know.** Two conditions apply to subscription plans. First, Fast mode runs on usage credits there. Second, in a Team or Enterprise organization, an Owner has to turn Fast mode on before members can use it with Claude Fable 5.2.